A request of more than 200k tokens, sent through the Claude API to Claude Sonnet 4.6 or Claude Opus 4.6, needs no beta header and is charged at standard pricing. Nothing has to be switched on, since such requests work automatically on both models. This has been the case since March 13, 2026, the day their 1M token context window came out of beta.